**Questions and answers about pagesjaunes for Claude**

*What is it for, and where is it found?*
pagesjaunes is a plugin for finding a suitable local professional in France. It has a listing in the Claude marketplace, and users add it with the "Add to Claude" button there.

*Which country's businesses does it cover?*
Its marketplace listing speaks of French businesses and of professionals in France.

*Is it only for tradespeople?*
No. Tradespeople are one of five categories in the listing, and the other four are restaurants, hotels, shops and services. The listing says that the user describes a need and is shown the most relevant nearby businesses that can help.

*What can a user learn about a given business?*
According to the listing, a user can look up when the business is open, read its reviews, view photos, and find contact details and practical information.

*Does the user have to switch to another window?*
The listing claims that this is not necessary, saying that everything from the search to getting in touch happens without leaving the conversation with Claude.

*How many tools does the plugin provide?*
It provides three. Their exact names are `search_businessesId_by_name`, `get_business_details_and_phone` and `search_businesses`.